A marketing-copy platform created its own Cloud KMS key for the records kept from clients' Claude requests. A developer disables that key while tidying up old resources, and later that hour clients begin reporting refused requests.

The key is the optional customer-managed encryption key for Enterprise Frontier Safeguards (EFS), a beta feature on Claude Models on Google Cloud (Google managed). If it becomes unavailable, the end customers who use it can have their requests refused within about an hour. The refusals last until the key works again, so the developer's fix is to make that key usable.

A key outage is faster and broader than a bucket outage. It can block those customers' requests to any Claude model. An unavailable bucket leads to refusals only on the models that EFS covers, and after a grace period of up to 24 hours.